**Q: Okay, I'm confused. The Anthropic Python SDK is supposedly built on `httpx2`, but `import httpx` works in the tests and gives me `httpx2`. Which import am I meant to write?**

The tests use an alias. In the anthropic-sdk-python repository, `tests/_alias_httpx.py` makes `import httpx` resolve to `httpx2`, and it exists so that `respx` can mock the client.

That alias applies to tests only. Everywhere else, the repository's CLAUDE.md says to import the library under its own name:

```python
import httpx2
```

The one exception is the vendored files, which are the only ones that alias it. Vendored code lives in `src/anthropic/_vendor/` and is re-copied from upstream instead of being edited.